`thinking: {type: "disabled"}` is the Claude API setting that turns thinking off, and the Models API reports whether a model takes it in `thinking.types.disabled.supported`. When that value is `false`, as it is for Claude Sonnet 5.5, the model rejects the setting with a 400 error. A model with no thinking support reports `true`. Even then the request can be refused for other reasons, such as an effort level the model doesn't allow with thinking off.